**Code review: onboarding script that calls the Claude API's Create Workspace Member endpoint**

The shell script under review adds Users to a Workspace with curl. Four comments follow, then the request in its corrected form.

**1. The Workspace ID is in the wrong place.** The draft put the Workspace ID in the JSON body. Create Workspace Member takes it as the string path parameter `workspace_id`, so it belongs in the URL between `workspaces/` and `/members`.

**2. The role menu includes a value that cannot be sent.** The draft let the operator pick `workspace_billing`. The `workspace_role` body parameter has the type `NoBillingWorkspaceRole` and cannot be `workspace_billing`. Limit the menu to `"workspace_user"`, `"workspace_restricted_developer"`, `"workspace_developer"` and `"workspace_admin"`.

**3. A comment misdescribes the version header.** The draft called `anthropic-version` mandatory. On this endpoint it is an optional string header. Sending it is fine, as the request below does with `2026-10-21`, but the comment needs fixing.

**4. Error handling looks only at the status.** The endpoint's own error codes are the value of `error.details.error_code` in the response body, so the script should read that field. It also needs a fallback branch, because the API's general HTTP errors can be returned too.

The corrected request, adding a User as a workspace admin:

```bash
curl https://api.anthropic.com/v1/organizations/workspaces/$WORKSPACE_ID/members \
    -H 'Content-Type: application/json' \
    -H 'anthropic-version: 2026-10-21' \
    -H "Authorization: Bearer $ANTHROPIC_API_KEY" \
    -d '{
          "user_id": "user_01WxYzAbCdEfGhJkMnPqRsTu",
          "workspace_role": "workspace_admin"
        }'
```